`enforceAvailableModels` changed behavior in version 2.1.354 of Claude Code, Anthropic's agentic coding tool. When the list of models allows the previous default model but not the new one, Claude Code keeps the previous default instead of taking the first entry in the list. The same release changed three platforms, Claude Platform on AWS, Claude Models on Google Cloud (Anthropic managed) and Amazon Bedrock (Mantle), so that each switches to an older Opus or Sonnet when the account lacks the new one.